**What can a PreToolUse hook in Claude Code actually do? Is it just a yes/no gate?**

It does more than gate the call. A `PreToolUse` hook, which Claude Code runs before a tool call inside the agentic loop, reports its decision in a JSON object named `hookSpecificOutput`. Through that object the hook can allow the call, deny it, or escalate it to the user so a person decides.

Two further options go beyond the verdict. The hook can change the tool's input before the tool runs, by placing `updatedInput` directly under `hookSpecificOutput`, and it can inject extra context for Claude with `additionalContext`, which Claude sees next to the tool result. One exception to know about: `EndConversation` calls skip `PreToolUse` entirely.